**Did anything surprising come up when people at Wondr Health tried out the AI coach?**

Evaluators told Wonda, Wondr Health's Claude-powered AI coach, things they wouldn't tell a human coach. That echoed what Wondr's Zendesk data had first revealed: participants using the company's existing Zendesk bot asked questions anonymously that they wouldn't ask a person. Anthropic's case study calls this the deeper result of the project. It argues that an AI coach trusted enough to surface such questions, and able to answer them accurately and safely, points to support that participants weren't getting before and to a new input into Wondr's care model. The Wonda observation came from evaluators during testing.